Picture a company with two Claude organizations, one used by engineering and one by support, whose vendor has asked it to apply to Anthropic. Debating which of the two applies while the clock runs wastes a window of roughly 60 minutes. The decision belongs before the link is opened, and the request for a fresh link comes when everything is ready. The thing that expires is the vendor's link to the Verification Portal, Anthropic's application site for programs including the beta Enterprise Frontier Safeguards.